**Column types and cell values in Redshift Data API results**

A result from the Amazon Redshift Data API describes types at two levels. The reference in the `redshift-api` skill of Anthropic's claude-tag-plugins repository documents both.

The first level is `ColumnMetadata`, one object per column. Its `typeName` field names the Redshift/Postgres type: integers appear as `int2`, `int4` or `int8`; floating-point numbers as `float4` or `float8`; text as `varchar`, `bpchar` or `text`; and time values as `date`, `time`, `timetz`, `timestamp` or `timestamptz`. The list also includes `numeric`, `bool`, `super`, `geometry`, `hllsketch` and `varbyte`. The `nullable` field is `0` for a NOT NULL column and `1` otherwise.

The second level is the cell. Every cell in `Records[]` is an object with exactly one key, and that key identifies the JSON type of the value:

| Key | JSON value | Database types |
|---|---|---|
| `stringValue` | string | varchar, char, text, date, timestamp, numeric, super |
| `longValue` | integer | int2, int4, int8 |
| `doubleValue` | float | float4, float8 |
| `booleanValue` | boolean | bool |
| `blobValue` | base64 string | varbyte |
| `isNull` | `true` | any NULL |

```json
[{"longValue": 42}, {"stringValue": "foo"}, {"isNull": true}]
```

Because `stringValue` carries several database types, the key alone cannot tell a `numeric` from a `varchar`; the column's `typeName` settles it. Timestamps use the form `YYYY-MM-DD HH:MM:SS[.ffffff]` without a `T` between date and time. A `timestamp` has no zone, while a `timestamptz` includes an offset. Values of `super`, the semi-structured type, arrive as a JSON string inside `stringValue`.